The chronology skill in the litigation-legal plugin of Anthropic's anthropics/claude-for-legal repository takes its significance framing from `## Side` in the practice profile, or from the per-matter posture when a matter overrides the default. If the side is "both" or "varies", it asks the user, for each chronology, which side's framing to apply. The underlying timeline is side-neutral, and only the significance read changes. The chosen framing is noted at the top of the output:

```
Significance tags applied from [plaintiff / defense] perspective.
```

A Statement of Facts variant uses the side default unless the user specifies otherwise.